A session launched with a flag or option that the managed `disableSideloadFlags` setting forbids does not start. With TypeScript Agent SDK v0.3.331 and Claude Code v2.1.331 or later, the result's `startup_failure_reason` field reports this as `sideload_flags_disabled`. A different refusal happens when managed settings list the API providers allowed on the machine and the session targets a provider outside that list, or an endpoint those settings don't pin. From Claude Code v2.1.285 onward, that case is reported as `provider_not_allowed`.